Some LLM gateways in the `anthropic` format return a successful `GET /v1/models` response that can't list Claude models. Claude for Outlook then has no accepted ID to offer and shows no model menu, but it usually falls back to one fixed ID. Serving Claude Opus 4.7 under that ID gets messages working for people who are already signed in, with no need to log out. Anyone signing in afterward enters it on the "Enter model name" screen. The ID to serve and share is `claude-opus-4-7`.